**How does my team get to see the request and response copies that EFS keeps?** *We're on Claude Models on Google Cloud (Anthropic managed), and I'm not sure whether retained means readable.*

Retained and readable are different things. After an organization gets access to Enterprise Frontier Safeguards (EFS, in beta), workspaces configured to retain data may keep copies of API requests and responses, but your team can read a copy in just two situations:

1. You have connected **Safety Case and Transcript storage**.
2. Anthropic flags the copy for your review.

If neither applies, the copy may exist without your team being able to read it. To avoid depending on Anthropic flagging a copy, connect Safety Case and Transcript storage.